Priya, a financial analyst at a furniture distributor, had Claude draft her March variance commentary as a doc. She pasted its link into a message to her manager, who replied that he couldn't get in. She wondered whether she should go back to copying the text into an email attachment, as she used to.

Nothing was broken. Claude Docs lets a finance team share and edit a draft, such as variance commentary, directly in Claude, but a doc stays closed to other people until the person who made it shares it. Priya needs to open the doc and click Share before her manager can see it. After that, the two of them can work on the same commentary inside Claude without passing copies back and forth.